**On my work laptop, which IT manages, `claude plugin eval` refuses any run with Bash and says there's no sandbox backend. Could company policy be involved?**

It could. On a machine your organization manages, a `sandbox` key in Claude Code's managed settings can be why shell-granting runs are refused. The error starts like this:

```
A shell tool (Bash or PowerShell) was granted but this machine cannot confine it (no sandbox backend on this platform, or it is not installed)
```

If a managed key is responsible, the full message ends with `this machine's managed settings:` followed by the key. You then have two options: ask your administrator whether the setting can be changed for your machine, or remove the shell grant from that run.